# "Your own CA" compared with "your own server certificate" in Claude Enterprise MCP tunnels

Of the three certificate arrangements for an MCP tunnel in Claude Enterprise, two have similar names and are easy to confuse: "your own CA" and "your own server certificate". The third is the setup token. All three are defined by how much is left to the setup component of the tunnel stack, the software you deploy for the tunnel.

## What the two have in common

Both take the certificate authority (CA) away from the setup component. You create the CA, and afterwards an Owner or Primary Owner adds it in claude.ai. The name "your own server certificate" can suggest that only the server certificate comes from you, but the CA does too. The setup token option is the single case in which the setup component creates the CA and adds it.

## Where they part

The difference is the server certificate for the stack's proxy. When you bring your own certificates, the CA is the mandatory piece and the server certificate is the optional one. Supplying only the CA puts you on "your own CA". Supplying both puts you on "your own server certificate".

## When the optional piece becomes required

Your own CA alone is insufficient in two situations:

1. You must keep the CA key out of the deployment.
2. You deploy with `kubectl apply` or Kustomize.

Either one is enough to require your own server certificate. A team that installs with `kubectl apply` needs it even if the team has no requirement about where the CA key is kept.